**Four job roles, four Claude Platform releases from 2024**

People on a product team cared about different announcements. This guide pairs a role with the 2024 release that met its need.

**The person who writes prompts** needed help getting a good one. The prompt generator, released in the Developer Console on May 10, 2024, served that purpose: it helped a developer steer Claude toward high-quality prompts fitted to particular tasks.

**The backend engineer** sent the same prompt content again and again and wanted faster, cheaper calls. Prompt caching, which caches prompts for reuse, reached the Claude API on August 14, 2024 as a beta feature. The release promised reductions of up to 90 percent in costs and up to 80 percent in latency. The larger number applied to cost, and neither was a guaranteed result for every request.

**The frontend engineer** wanted the SDK to work from a browser. Support arrived on August 22, 2024, when Claude API responses began returning CORS (cross-origin resource sharing) headers. The engineer had to turn the feature on by placing this setting in the SDK instantiation:

```
dangerouslyAllowBrowser: true
```

**The administrator** had to keep several projects apart. Workspaces joined the Developer Console on September 10, 2024. With them the administrator could group API keys, follow usage project by project, set custom spend or rate limits, and control access through user roles.

The four releases also divide by location. The prompt generator and Workspaces were parts of the Developer Console. Prompt caching was a feature of the Claude API, and browser support combined headers from the API with an option in the SDK.